**Reviewing a pull request that renames `BetaSkill` to `BetaContainerSkill` in our Messages code after moving to Python SDK 1.2.0. Is that rename legit, and did any fields change?**

The rename is correct, and the fields are unchanged. In the Anthropic SDK releases that stopped sending the `skills-2025-10-02` header from the beta Skills namespace, such as Python 1.2.0 and TypeScript 0.122.0, the beta Messages type for a Skill reference inside a container became `BetaContainerSkill`. It still has `type`, `skill_id`, and `version`.

`BetaSkill` did not disappear, which makes leftovers easy to miss: the name now refers to the Skill resource from the Skills API. The naming follows the non-beta types, where `Skill` is the resource and `ContainerSkill` is the container reference. Check that each remaining `BetaSkill` in the pull request means the resource.